Both kinds of request, a fresh sign-in and a refresh, are covered once an app in the Sign in with Claude beta is moved from ES256 to RS256. The ID token's `sub` value is left alone, and refresh tokens the app already holds are not revoked by the move. A team that later wants ES256 again can reverse the decision with the same Claude Console control, choosing **ES256** for **ID token signing algorithm**.